Rafael, a technical writer who maintains a documentation site, copied a size-checking hook into his Claude Code setup. A very large file went through without complaint, and he wants to know why.

His script is the example configuration-driven hook from the hook-development reference in the plugin-dev toolkit, a hook whose settings come from `.claude/my-plugin.local.json`. It skips every check with `exit 0` unless `strict_mode` equals `"true"`, and the default is `false`:

```bash
if [ "$strict_mode" != "true" ]; then
  exit 0
fi

input=$(cat)
file_size=$(echo "$input" | jq -r '.tool_input.content | length')
```

Only in strict mode does the script read the hook input with `input=$(cat)`, measure the content with `jq -r '.tool_input.content | length'`, and compare the result to `max_file_size`, the configured maximum. Rafael turns the comparison on by setting `"strictMode": true` in the configuration file.